**Sliding windows and declared boundaries**

Chat applications have long controlled context size by keeping only recent turns:

```python
window = messages[-N:]
```

Preserved thinking on the Claude API changes what this costs. On a model that runs the prefix check, such as Claude Fable 5.1, a replayed `thinking` block is verified against the conversation that preceded it. Dropping the oldest turns whole alters that conversation. The break is called `rolling_truncation`, its kind is `blocks_removed`, and the `prefix_diff.py` script attributes it as `messages[0..k] removed`.

No client-side form of the window keeps the thinking unless the `compact-2026-09-04` beta is in use. Under that beta, on-demand compaction keeps it, provided the window summarizes the old turns. Dropping alone is not enough.

A harness has three kinds of choice. It can hand the work to server-side compaction or context editing. It can adopt simple compaction, sending a summary and the new turn with nothing older. Or it can keep the window and give up the retained turns' thinking, either by a deterministic, recorded strip or by sending `drop_block`, a `prefix_mismatch_behavior` mode. The strip and `drop_block` are equivalent in effect, and the impact should be measured.

Compaction also bears on when `system` and `tools` may be rendered afresh. Only three declared boundaries exist: a new conversation, a reset that the user invokes, and a request after compaction that sends no thinking blocks. A compacted request that still carries thinking blocks does not qualify.

A model switch is not a boundary. If text re-rendered at a switch persists into later requests on the model that minted the blocks, the check fails. A fixed prompt per model can fail too, whenever one model that runs the check reads blocks from another that runs it.